# What Happened to `budget_tokens`: Fixed and Adaptive Thinking in the Claude API

Extended thinking lets a Claude model reason before it answers. The Claude API has two ways to request it, and the model decides which one is valid.

The first is a fixed budget. Older Claude models that do not use adaptive thinking take `thinking: {type: "enabled", budget_tokens: N}`. The number `N` has a floor of 1024 and must stay below `max_tokens`. With `max_tokens=16000`, a budget of 8000 is valid, while 512 is too small and 16000 is too large.

```python
thinking={"type": "enabled", "budget_tokens": 8000}   # older models only
```

The second is adaptive thinking, in which the request carries no token budget. It is the form to use on Fable / Mythos 5/5.1/5.2, Opus 4.6+ and Sonnet 4.6+.

```python
thinking={"type": "adaptive"}
```

The status of `budget_tokens` differs across the newer models:

| Models | Status of `budget_tokens` |
|---|---|
| Opus 4.6, Sonnet 4.6 | Deprecated |
| Fable / Mythos 5/5.1/5.2, Opus 4.7+, Sonnet 5+ | Removed, and sending it returns a 400 |
| Claude Haiku 5.5 | Returns a 400 |

Claude Haiku 5.5 offers adaptive thinking as its only mode and has it on by default.

Claude Opus 5.6, Claude Sonnet 5.6 and Claude Opus 5.5 go further, because thinking on them is always on. Leaving out `thinking` and sending `{"type": "adaptive"}` are equivalent on these three models. A thinking budget is rejected with a 400, and `{"type": "disabled"}` is rejected with a 400 at every effort level.